**Q: I use Claude Desktop through Claude for Government. Can it make an actual poster or slide deck, or only describe one in text?**

It can make the real thing with Design and Slides, a beta feature of Claude Desktop in Claude for Government. You ask Claude for either a design or a slide deck. A design might be a mockup, a poster, or a web page, for example. The result opens beside your conversation, and both of you can work on it: Claude can edit it when you ask, and you can edit it yourself. Your administrators have to turn Design and Slides on before you can use them, and you need Claude Desktop 6.6395.0 or later.